A brand protection manager at a furniture maker finds the company's product photos on a review blog. A freelancer shot them years ago, and nobody is sure who owns them now or whether the blog's commentary makes the reuse lawful. He would like a quick yes or no.

The takedown skill in the ip-legal plugin of Anthropic's claude-for-legal repository is written not to supply one silently. It follows the section of the practice profile, the plugin's configuration for a legal team, titled `## Decision posture on subjective legal calls`. Uncertainty can concern whether a use is fair, whether the user's side is the rights holder, whether the work is actually theirs, or whether fair use defeats a claim the user received. In each case the skill tells Claude to surface the factors and flag the question for attorney review. The manager gets the open ownership and fair-use issues laid out for counsel.